Extra fields are how SDK code sets `auth` or `agent_token_header` on an MCP server entry for self-hosted Claude Managed Agents, since the SDK has neither field. Both fields make the server send an agent token, the signed JWT naming the agent. Sending the request as plain JSON also works. The Python, TypeScript, Go, Java, PHP and Ruby SDK pages show how to send extra fields. Where a page shows them only at a request's top level, make the entire `mcp_servers` list the extra field, with the token field inside its entry.